**Our gateway calls its models things like `corp-claude-opus`. What does the `gateway` block look like for that?**

If the gateway otherwise accepts Claude API requests, set `inference.provider` to `gateway` on your self-hosted Claude Managed Agents server and use the `anthropic-messages` format:

```yaml
inference:
  gateway:
    url: "https://llm-gateway.example.com/v1/messages"
    format: anthropic-messages
    # Quote every model_map value.
    model_map:
      claude-opus-5-6: "corp-claude-opus"
      claude-sonnet-5: "corp-claude-sonnet"
```

For this format, `url` is the whole URL of the gateway's Messages route and has no `{model}` placeholder. In `model_map`, the left side is the Claude API ID that an agent names, and the right side is the ID your gateway expects. An agent on `claude-sonnet-5` reaches the gateway as `corp-claude-sonnet`. The gateway's credential is configured separately, in the `credentials` block.